Only a Claude Enterprise organization can programmatically list or overwrite the GitHub repositories that Claude uses from Slack through a Bundle. The feature also still has beta status. Both points apply to the Claude Tag API, where the endpoints for a Claude Tag Bundle's repositories live. An engineer at an Enterprise organization who builds against those endpoints works with the beta header whose value is `experimental-claude-tag-2026-10-21`.